An engineering manager has connected Claude to his team's issue tracker. Claude can now reach the tickets, but the ones it files ignore the team's conventions for titles and descriptions. He wonders whether he chose the wrong kind of integration.

The connection is doing its job, and a second piece is missing. MCP (Model Context Protocol) connects Claude to external services and data sources. Skills, which are folders of instructions, scripts, and resources, provide procedural knowledge: instructions for how to complete specific tasks or workflows.

The two can be used together. MCP connections give Claude access to tools, while skills teach Claude how to use those tools effectively. The manager keeps the MCP connection for access to the tracker and writes a skill that describes how his team files tickets. Code execution must be enabled for skills.